Three health-related facts about a Claude customer can each stand between it and a beta program from Anthropic. Processing protected health information (PHI) is one, because on Claude Platform accepting the terms opens access only to organizations without PHI, whether or not they have a Business Associate Agreement (BAA) with Anthropic. HIPAA readiness being switched on is another. The BAA itself is the third, since it currently rules out the program on Claude Models on Google Cloud (Google managed) and Amazon Bedrock. The program in question is Enterprise Frontier Safeguards (EFS).